**Existing Claude accounts after an organization enables single sign-on**

When a company enables single sign-on (SSO) for its Claude organization, some employees may already hold Free, Pro, Team, Max or Ultra accounts tied to the company's verified domain. Their access afterward depends on two things: whether each person is added to the company's SSO application, and whether the setting "Require SSO for Claude" is turned on.

People who are added to the SSO application keep their earlier accounts. They can move between those accounts and the Team or Enterprise plan account by clicking the profile icon with their initials in the bottom left corner.

For people left out of the SSO application, the setting decides the outcome. While "Require SSO for Claude" is off, they still reach their existing accounts by choosing "Continue with email". Once it is on, they lose access, since they have no way to log in through SSO. The accounts are not deleted in that case. They continue to exist but are inaccessible. An organization that intends to enforce SSO should therefore advise these employees to save or export their conversation history before the change.

Making an account unreachable differs from closing it. An organization on a Claude Enterprise plan that wants every personal account on its domain closed can do that by claiming and migrating the accounts on the domain. A user who has been added to the SSO application can also close their own personal account and bring over what can move to the Team or Enterprise organization.